Two identifiers sit side by side in the Java code of a theatre's box-office assistant, both stored in variables called something like `id`. A new developer keeps passing the wrong one and wants a rule to follow.

Claude Managed Agents has two kinds of object here. The agent is the persistent, versioned configuration of model, system prompt and tools, and a session is a run started from an existing agent. The Java SDK's beta namespace follows that split. Lifecycle calls (`update`, `versions().list`, `archive`) sit under `client.beta().agents()` and take the agent ID. Sending messages sits under `client.beta().sessions().events()` and takes the session ID.

```java
// session ID
client.beta().sessions().events().send(session.id(), EventSendParams.builder()
    .addEvent(BetaManagedAgentsUserMessageEventParams.builder()
        .addTextContent("List unsold seats for Friday")
        .build())
    .build());

// agent ID
client.beta().agents().versions().list(agent.id());
client.beta().agents().archive(agent.id());
```

For live replies, the session's event stream is opened before sending, as it delivers only events that occur after it opens.